**One owner per session: ownership of remote sessions in the Compliance API**

Every session that the Compliance API returns from `GET /v1/compliance/apps/sessions/remote` belongs either to a person or to an agent, and no session belongs to both. These remote sessions include Cowork sessions in the cloud and Claude Tag sessions from Slack. The endpoint serves Claude Enterprise organizations only, and coverage of some products is in beta.

When a person owns the session, the `user` object holds that person's `id` and `email_address`, while `agent_id` and `started_by_user` are both `null`. The email address becomes `null` after the owner has left every organization that the Compliance Access Key can read.

When an agent owns the session, the fields reverse: `user` is `null` and `agent_id` holds an ID that begins with `cagt_`. A Claude Tag session triggered by a Slack mention is the typical case. The human who started it appears in `started_by_user` if one was recorded, so a Claude Tag session can have no value there.

Cowork scheduled tasks follow their owner. Each cloud run takes place in a `cowork_remote` session with the same owner as the task. A task that a user set up in Cowork therefore produces user-owned sessions that name that user, even though a schedule triggered the work.

Ownership decides what the `user_ids[]` filter returns, since it compares IDs against the owning user alone. A filter for one employee finds the sessions of the scheduled tasks that employee created in Cowork. It omits an agent-owned Claude Tag session even if the same employee started it, because any use of `user_ids[]` removes all agent-owned sessions from the results. The IDs for the filter come from the List organization users endpoint, a lookup that an organization-wide listing does not need.